Claude in Excel reads every sheet of a workbook before it answers a question about the model, and it does not guess from part of the file. In Claude Academy's tutorial on validating an ASC 606 revenue model, it went through all six sheets first and then explained how they connect. The full read prevents errors from incomplete context and gives Claude a baseline for follow-up questions.